`agent.spawn` is a mod hook in Claude Code whose reach over workflow agents grew in version 2.1.300. Before that release, the only thing the hook could do with a workflow agent was refuse it. From 2.1.300 on, it can also rewrite two of the workflow agent's values, its `prompt` and its `model`.